Claude Tag (beta API, Claude Enterprise organizations only) gives channels `slch_` IDs and workspaces `slws_` IDs. To translate from Slack's own IDs to these in Terraform, use the `find_one_by` argument on the Anthropic provider's data source for one channel or one workspace. A different question is which settings are actually in effect once inherited values are counted, as opposed to what is stored. The same data sources answer it when you set `include_inherited = true`.